`performance-insights` and `inventory-operations` are merchant flows in the anthropics/commerce-agents reference. `performance-insights` calls `get_business_snapshot`, `query_metrics` and `get_campaign_performance`, adds `run_analysis` only when `enable_analysis` is set, and presents with `present_metrics`. `inventory-operations` calls `get_inventory_alerts`, `get_order_issues`, `get_pending_changes` and `stage_inventory_action`, and its presentation tools are `present_digest` and `present_change_preview`.